After swapping a legacy Opus model for the current one, a prompt that filled the 1M-token context still meets the same window, and synchronous output stays capped at 128K tokens. Two settings deserve a second look, though. Effort, the parameter that steers adaptive thinking, starts at `medium` on the Claude API where it used to start at `high`. Adaptive thinking is also now always on. Both differences come with upgrading from Claude Opus 5 to Claude Opus 5.6.